The Claude Code Analytics Admin API gives programmatic access to daily aggregated metrics about Claude Code users, which an organization can turn into custom dashboards. It offers more detail than the basic Analytics dashboard in the Claude Console at `platform.claude.com/spending/claude-code`, and it avoids the complexity of the OpenTelemetry integration. The API is available on the Claude API and requires Admin API credentials.